Priority access during high-traffic periods, early access to new features and greater usage rates are features of Claude Pro. A team does not give them up by choosing Anthropic's plan for teams, because that plan carries every Pro feature, including these three. Anthropic stated this on May 1, 2024, under the label "Everything in Pro," when it introduced the Claude Team plan.